**Before and after: editing a draft limit request for Claude Platform on AWS**

An Admin drafted answers for the **Request higher limits** form, which opens from the button at the top right of `platform.claude.com/spending/rate-limits` in the Claude Console. Anthropic support reviews submissions, and each organization gets one per 24 hours, so the draft was edited before sending. Figures are illustrative.

| Field | Draft | Revised |
| --- | --- | --- |
| **Which models?** | Claude Opus 5.6 and a second model | Unchanged |
| **Peak tokens per minute: Input** | 900,000, of which 600,000 are cache reads | 300,000 |
| **Peak tokens per minute: Output** | 12,000,000 per day | 40,000, from the busiest minute |
| **What are you building, and why do you need higher limits?** | "We're on Custom tier." | Use case, reason, request for a higher tier, separate numbers for the second model |
| **Expected monthly spend** | 8,250.75 | 8250 |
| **Contact email** | Blank | One address |

**Reasons for the edits**

- Tokens read from the cache stay out of **Input** because, for most models, input-token limits ignore them.
- Both token boxes take per-minute peaks and not daily totals. One pair of numbers covers every selected model, so differences belong in the description.
- **Custom tier** is shown to all Claude Platform on AWS organizations and identifies nothing. Organizations begin on the Start tier and can rise automatically through a record of paid AWS Marketplace invoices.
- Spend is a whole-dollar US amount, and approximate numbers are acceptable.
- All fields need a value, and the reply arrives at the contact address.

Organizations with HIPAA readiness enabled, a Zero Data Retention arrangement, or customer-managed encryption keys turned on can't submit this form.